**C#: `Betas` is missing from an object initializer**

An initializer such as `new ModelListParams { Betas = [beta] }` stops matching its class when a file imports the non-beta namespace and the project uses the C# Claude SDK for API version `2026-10-21`:

```csharp
// Before
using Anthropic.Models.Models;

var page = await client.Models.List(new ModelListParams { Betas = [beta] });
```

Both `ModelListParams` and `ModelRetrieveParams` in that namespace dropped the property. Keep the initializer, send the call through `client.Beta.Models.List`, and point the `using` at `Anthropic.Models.Beta.Models`, where classes with identical names live.